Group chats that place a tutor among several learners were part of Owen Henkel's vision when Anthropic's customer case study was written. He pictured the tutor as one member of a conversation with multiple students. Two efforts were already under way at that point: expansion to more countries and the development of open-ended lessons beyond the core curriculum. All of this concerned Rori, the math tutor that Henkel's organization, Rising Academies, built with Claude.